An IT administrator rolled out a company-wide Claude Code policy on Friday and noticed on Monday that one entry held an invalid value. Her fear was that a single mistake had left every developer's laptop without any policy over the weekend.

Managed settings, the Claude Code settings an organization deploys through `managed-settings.json`, an MDM policy or server-managed settings, don't fail that way. When they contain invalid entries, Claude Code goes on enforcing the rest of the file. Some keys also fall back to a stricter value until the entry is corrected.

One condition matters: this describes invalid entries inside a document that parses. A managed settings document that isn't valid JSON at all is a separate case, known as "Managed settings document could not be parsed". To list the entries Claude Code rejected, she runs `claude doctor`.